An engineer at a meal-delivery company is rolling back self-hosted Claude Managed Agents on Kubernetes. She scales the servers down to zero, turns to another terminal, and finds them running again a little later with her edits gone.

The company manages its cluster with Argo CD. A tool of that kind can undo manual changes and restart whatever was stopped when its automated sync is on, which interferes with a rollback that depends on the dispatcher and servers staying down.

She should turn off automated sync before she starts stopping components. It stays off until two conditions both hold: everything runs again, and the tool's source matches what she deployed. The same applies to any similar tool that manages a self-hosted Claude Managed Agents deployment.